**Going beyond the documented Claude API in TypeScript**

Can a typed client handle something its definitions never mention? For endpoints, parameters and response properties of the Claude API that are undocumented, the answer is yes. A request that departs from its declared type isn't subjected to runtime validation, and a response with additional properties keeps them, unvalidated. The type definitions describe the documented API for your convenience and leave the rest reachable. This is the behavior of the Anthropic TypeScript SDK, installed from npm as `@anthropic-ai/sdk`.